**The default stall limit for subagents in the TypeScript Agent SDK**

A subagent in a TypeScript Agent SDK session normally counts as stalled after 600000 milliseconds. Since Claude Code v2.1.257, that figure is derived while the stream watchdog (the check that aborts a response whose body stops streaming) is on: it is `CLAUDE_STREAM_IDLE_TIMEOUT_MS` plus 5 minutes, so raising that variable raises the default. Turning the stream watchdog off gives `600000`, which was the only default before v2.1.257. An explicit limit goes in `CLAUDE_ASYNC_AGENT_STALL_TIMEOUT_MS`, passed through the `env` option of `query()`.

```typescript
options: {
  env: { ...process.env, CLAUDE_ASYNC_AGENT_STALL_TIMEOUT_MS: "120000" },
}
```